A first response from Claude that misses some requirements can still be a useful starting point. If the next prompt hands that response back with a clear, narrow assignment, such as removing emojis from a technical article, Claude has a focused task for improvement and can concentrate on it. That focus is the reason generate-then-revise chaining, a two-step chaining workflow of drafting and then revising, works.